Requests to the following endpoints come under the data handling status of Claude Managed Agents (beta), Anthropic's managed agent harness:

```
/v1/agents
/v1/sessions
/v1/environments
```

That status is "not eligible" for HIPAA, across all Managed Agents sub-features. It is also "not eligible" for Zero Data Retention (ZDR), with an exception for self-hosted Managed Agents under Legacy ZDR.